**Q: Our Claude org's API keys can suddenly invite members. Does anything log changes to that permission?**

The Compliance API's Activity Feed does. The Claude Console setting involved is **Allow API keys to perform sensitive actions**, which lets API keys send sensitive Admin API requests such as invitations. A change to it is recorded in `claude_organization_settings_updated`, as an update named `api_key_sensitive_actions_enabled`. Search the feed for entries of the first kind, then keep those that contain the second.

To see the current state, open the Security page at https://platform.claude.com/settings/security. Anthropic turned the setting on in some organizations so that existing scripts kept working. While it's on, someone who finds a leaked key can perform sensitive actions too, so switch it off if nothing needs it.